**`tool_result` block: fields for success and failure**

The `tool_result` block in the Claude API returns the outcome of a tool call to Claude. Whether the call worked or failed, the block has `"type": "tool_result"`, a `tool_use_id` equal to the `id` of the `tool_use` block that requested the call, and `content`. A failed result holds the error text in `content` and adds `is_error`, which is the only difference between the two forms. In this Python comparison, `block` is the `tool_use` block, `result` is the tool's output and `exc` is a caught exception:

```python
# Success
{"type": "tool_result", "tool_use_id": block.id, "content": json.dumps(result)}

# Failure
{"type": "tool_result", "tool_use_id": block.id, "content": str(exc), "is_error": True}
```